A chief operating officer has watched a dozen developers at her company adopt an AI model. She asks whether such a tool can spread past engineering into finance and client work, and how far it has gone elsewhere.

Power Digital, a marketing agency, gives her a figure to compare. According to Anthropic's article of September 23, 2026, Claude ran across the company at that date, from client deliverables and finance operations to the models built into Power Digital's own products. Usage had grown from about 12 engineers in January to more than 800 people by the time of publication. Her starting point resembles Power Digital's, since its use also began with a small engineering group. The later uses named by Anthropic cover work sent to clients, internal finance, and the company's products.